On third-party consents, the closing-checklist skill in Anthropic's corporate-legal plugin (claude-for-legal repository) rejects a one-size answer. It states that extracting consent requirements from material contracts depends on two things: the default rules of the governing law and the specific anti-assignment language in each contract. The skill accordingly tells Claude to research the applicable rule for each contract rather than assume a default when building an M&A deal's closing checklist.